After the organization's synced files were slated for removal, a systems administrator at an architecture studio is asked two things by his manager: when did the cleanup begin, and are the files gone? He has only a chat message saying "kicked it off."

The Compliance API activity feed has a separate activity type for each question. `org_sync_deleting_synchronized_files_started` records that the organization started deleting synchronized files, and `org_sync_synchronized_files_deleted` records that the organization's synchronized files were deleted. One request to `GET /v1/compliance/activities` can filter for both:

```
GET /v1/compliance/activities?activity_types[]=org_sync_deleting_synchronized_files_started&activity_types[]=org_sync_synchronized_files_deleted
```

The first type answers the question about the start. For the second question he looks for the "deleted" activity, since the "started" one reports only that deletion began.